When sizing an OTLP receiver for Claude API traces, plan around three clocks. Everything in one delivery, counting a resend, has to finish inside 10 seconds. Within each request, the secure connection must be negotiated in 5 seconds, and the response headers must be sent in 5 seconds. These are the delivery timeouts of Claude's OpenTelemetry export, and an endpoint that doesn't respond in time produces a Timeout error for the destination in the Console.